**Q: I'm new to Zoom's Windows SDK and use Claude for coding help. Is there a write-up of how the custom meeting window mode works internally, and should I read something first?**

Yes. The Zoom plugin, a partner-built Claude plugin in the GitHub repository anthropics/knowledge-work-plugins, includes a concepts page titled "Custom UI Architecture — How It Actually Works". It belongs to the plugin's Zoom Meeting SDK (Windows) skill and sits at `partner-built/zoom-plugin/skills/meeting-sdk/windows/concepts/custom-ui-architecture.md`. The page lists one prerequisite, the SDK Architecture Pattern page (`sdk-architecture-pattern.md`), so read that first. The Custom UI page then covers enabling the mode, the child windows the SDK creates, rendering backends, input forwarding and the license check.